Message Batches, the asynchronous groups of Messages API requests handled by Claude's Message Batches API, mostly complete within 1 hour. The maximum processing time is 24 hours. The first figure describes what is typical and is not a promise for any given batch, so an application that submits work to `POST /v1/messages/batches` should be able to wait as long as a full day for a batch to complete.